**Glossary of measures in the JAKALA case study**

Anthropic's case study of JAKALA, a data and AI company that builds production agents on the Claude Agent SDK, relies on several measures. Each has its own scope.

**Campaign-optimization cycle.** This is one complete loop of optimization on a client account. Before Claude, a loop on a complex multi-channel account lasted 5 to 7 working days and had five parts: pulling data from 8 to 12 systems, hand-consolidating it in business intelligence tools, running scenarios, building a deck, and presenting to the client. Each iteration capped how fast ROI could improve. The reported figure afterward is under 24 hours, and it applies to accounts running JAKALA's hybrid agent model, in which agents propose actions and people review, approve, and execute them.

**Planner time before Claude.** In JAKALA's Activation business, which handles media, campaign, and engagement delivery, senior planners on multi-market accounts were giving 40 to 60 percent of the week to assembling data, building reports, and stress-testing hypotheses, time that was not spent making decisions.

**Client satisfaction score.** Scores were gathered through structured client feedback cycles. The reported increase is 35–40%, limited to hybrid-managed accounts.

**Findability Index.** Unlike the measures above, this one describes client brands and not JAKALA's own delivery. It is produced by JHorizon, a proprietary JAKALA product that gauges how visible a brand is inside generative AI engines. Clients use the index as a recurring KPI.